Most of a chess-commentary site lives in pods on Amazon EKS, and its developer wants the shortest setup for letting those pods call Claude. A nightly job that writes tournament recaps, however, runs on a plain EC2 instance outside the cluster.

Workload Identity Federation, in which a workload exchanges an identity token for access to the Claude API, gives EKS workloads a choice. The Kubernetes projected-token path has fewer configuration steps, but it works only inside a pod. The recommended path calls the AWS STS `GetWebIdentityToken` API and works anywhere the workload has AWS credentials, which includes Lambda, EC2, ECS, and EKS.

For this site, the shorter path would serve the pods and leave the recap job uncovered. Choosing `GetWebIdentityToken` means more configuration up front, and it lets the pods and the EC2 job share one integration.